Hana's code refers to an add-on to the Model Context Protocol (MCP) by its name string. Hearing that the add-on was about to mature to the next level, she started writing a lookup table to handle a renamed version for each level.

The table is unnecessary. An MCP extension is named by an extension identifier in the format `{vendor-prefix}/{extension-name}`, such as `io.modelcontextprotocol/oauth-client-credentials`. Extensions move through lifecycle stages called Experimental, Beta and Stable, and the identifier does not change when the stage changes. The string that Hana uses while an extension is in Beta is the same one that names it once it becomes Stable. It also follows that the identifier alone does not tell her which stage an extension is at.